A university lab's research programmer has heard that coding agents can keep working with less supervision, but he doesn't know where to begin with his own projects.

Delba de Oliveira and Michael Segner offer a starting method in the Claude Code article "Loop engineering: Getting started with loops" (June 30, 2026). Loops are agents repeating cycles of work until a stop condition is met. The authors suggest looking at work you already do and picking one task where you're the bottleneck. Then ask which piece you could hand off. Can you write the verification check? Is the goal clear enough? Does the work arrive on a schedule? Once he has an idea, he should run the loop, observe results such as where it stalls or over-reaches, and iterate on it. He might start with the analysis code that always waits on his manual check.